**Draft step (e) of the math-proof siege proof tail**

The draft step of `/math-proof:siege` launches one `math-proof-judge` sub-agent with the DRAFT BRIEF to write DIR/proof.md, DIR being the run directory. If the file does not exist once the step is over, the draft judge is launched one more time with this added first paragraph:

```
DIR/proof.md was not written; write it now from the material named below.
```

If proof.md still does not exist, the run stops and reports. R is the number of the last round whose wave actually ran; when R = 0, the judge is told to work from the summary and ledger.